# Administrator's checklist for Claude Code 2.1.290

Use this list when you roll out the October 5, 2026 release to an organization.

1. **Check the gateway database.** The Claude apps gateway's minimum supported PostgreSQL version dropped from 14 to 11. A database on version 11, 12 or 13 now meets the minimum.
2. **Tell people about the Deny button.** The gateway's sign-in approval page gained a Deny button. Pressing it ends the pending sign-in, and the terminal that was waiting stops within seconds.
3. **Look at how managed settings files are stored.** Managed settings are the settings your organization controls. The release added a warning for a managed settings file that is a link to a file outside the managed settings folder.
4. **Expect questions about sandbox settings.** When managed settings ignore sandbox allowRead paths or allowed domains that a user configured, `/status` and doctor began showing a warning. A user who reports that a path or domain setting has no effect should look there first.
5. **Revisit startup traffic.** `CLAUDE_CODE_DISABLE_NONESSENTIAL_TRAFFIC` was extended so that it also skips the connection warm-up at startup. Machines that already set the variable get this change with the update.
6. **Review Slack channel instructions.** For Claude Tag, which is Claude in Slack, the channel instructions limit became 8,192 characters instead of bytes. Channels with non-English instructions get the same room as English ones, and the Configure page shows a character count beside Save.